**Do fallback models need to support async tools too?**

I assumed only my primary model mattered. I use server-side fallback on the Claude Messages API, and my requests include the wait tool.

**Answer:** Fallback models matter as well. The rules apply to any request with the wait tool, a running result (`status: "running"`), or a late result sent afterward for the same call.

If you list models in `fallbacks`, each must support async tools, and one that doesn't causes a 400 error. With `fallbacks: "default"`, the API passes over fallback models that lack support. Should that leave none for the refusal's category, the refusal stands. Handling fallback in your own client doesn't avoid the requirement, because the model you switch to must support async tools too.